Two lawyers at different companies sit down to the same setup. Hannah already has a memo listing her fallback terms and doesn't want to retype it. Jorge has nothing written and a new hire starting soon.

The cold-start-interview skill of the privacy-legal plugin (Anthropic's claude-for-legal repository) handles both. Before its structured questions on DPAs (data processing agreements), it asks for an existing DPA template, negotiation playbook or fallback-positions memo. Hannah can paste the contents or share a file path, and the skill tells Claude to extract the positions, confirm them and skip the matching questions.

Jorge says "no" and answers one question at a time. Because he uploaded no DPA playbook, the skill offers at the end of that part to write his captured positions up as a standalone, team-facing DPA playbook to circulate or hand to a new privacy hire.